Cache entry availability in Claude prompt caching has a timing condition: an entry, the stored prompt prefix that other requests can read, is usable only after the first response starts. Sending the request is not enough. For parallel requests that share a prefix, the order that produces cache hits is to send one request, wait for its response, and then send the remainder.